**`network` update entry: what it covers and its mode values**

The `network` entry in the `updates` array of an `environment_updated` activity (Claude Compliance API, `GET /v1/compliance/activities`) records changed networking settings: the mode, the host allowlist, or whether package-manager or MCP server egress is allowed. `previous_value` and `current_value` state the networking mode before and after. Their values are `"limited"`, `"unrestricted"`, `"unspecified"`, `"custom_only"` and `"package_managers_and_custom"`. The last two are earlier forms of `limited` and may appear on older records.

```json
{
  "type": "network",
  "previous_value": "limited",
  "current_value": "unrestricted"
}
```